A vending-machine operator's restocking agent needs to tell Claude that a machine never responded. To be thorough, the developer plans to mark the error twice and leave the message blank.

Neither part is allowed on the Claude Messages API. The `status` field of a `tool_result` block, used by async tools, has the value `failed` for a call that ended with an error, and it means the same as `is_error: true`. A block can't have both `status` and `is_error`, whatever their values, and `is_error: false` counts. The `content` of a `failed` result must be text and can't be empty, the same rule as for `is_error: true`.

```json
{
  "type": "tool_result",
  "tool_use_id": "toolu_01",
  "status": "failed",
  "content": "Machine 27 did not respond to the stock query."
}
```

Code that sets `status` should drop `is_error` from that block. In batch processing, a `tool_result` block can't have `status` at all.